The working folder in Claude Cowork's cloud cost anomaly workflow holds three inputs: the billing CSV, the tag-to-team mapping, and last month's report. An example folder, `Infra / cloud-cost / 2026-04`, contains `aws-cur-2026-04.csv`, `tag-team-map.csv` and `2026-03-anomaly-report.md`. You give Claude access to the folder in the Claude desktop app. From these files Claude gets the baseline and the ownership map, and it writes the anomaly report back to the same folder.